**Q: I'm new to field sales and lose a lot of time trading emails to book visits. Does Badger Maps have anything that lines up meetings in the places I'm about to drive to?**

It has a Badger AI feature named "Automated Scheduling Emails." As the Badger Maps (Standard) listing in the Claude marketplace describes it, Badger AI analyzes your routes before you leave for the field, then sends targeted email blasts to prospects in the areas you are visiting. Badger Maps says that by the time you are on the road, meetings are already being set up around your existing schedule. The listing's tagline for the feature is "Scheduling, without the back and forth."